Setting up Claude Models on Google Cloud (Anthropic managed) for the first time involves three prerequisites. There must be a Google Cloud Marketplace subscription, two services have to be enabled, and an Anthropic organization is needed. The product is the Anthropic-operated Claude API accessed via a Google Cloud project, with billing through the Marketplace. Installing an SDK client, such as Python's beta `AnthropicGoogleCloud`, is a separate step from this first-time setup.